**Q: Are suggestion chips in commerce-agents cleaned up before display? What limits apply?**

They are. In anthropics/commerce-agents, suggestion chips are the tappable follow-ups carried by the `present_suggestions` tool, and `sanitize_suggestion_chips` in `commerce_common/fencing.py` runs on that tool's `PresentSuggestionsPayload`. The function takes out invisible and control characters, collapses whitespace, and drops chips that are empty. It also enforces two limits: 80 characters for each chip and four chips at most. If no chip survives sanitizing, the payload fails. A call whose chips hold nothing but whitespace or control characters would end that way.